Buffering, where a model gateway holds a reply back instead of relaying it as it arrives, can break long streamed replies in self-hosted Claude Managed Agents. The first choice is to turn buffering off in the gateway. Only if that can't be done should streaming be turned off on the server. Left alone, a reply held past `limits.stream_idle_timeout` (5 minutes by default) makes the server retry until the turn fails, and each attempt might be billed.